Buy-side advisory, capital raises and debt origination were the three services that one Claude customer planned to add on its way to becoming a full-service investment bank. Anthropic's case study describes them as a planned expansion beyond the firm's focus at the time, sell-side M&A (mergers and acquisitions). The firm is OffDeal, the AI-native investment bank that built its agent Archie on the Claude Agent SDK.